**How to get oriented in a Claude Code terminal session after updating to 2.1.284**

These steps cover features that Claude Code 2.1.284 introduced on September 28, 2026.

1. **Confirm the version.** Run `claude --version`.

2. **Check the permission mode.** With this release, interactive terminal and VS Code sessions started in auto mode whenever no permission mode was configured, on every plan and every provider. To start in another mode, set `permissions.defaultMode`, which still overrides the auto mode default.

3. **Answer outside reads one at a time.** Auto mode prompts before Claude reads something outside the working directories. The release added the answer "Yes, but ask again next time" to that prompt. Choose it to let one read through and still be asked about later ones.

4. **Set Ultracode separately from effort.** Ultracode became its own toggle in `/effort`. Press Tab there, or type one of these commands:

   ```
   /effort ultracode on
   /effort ultracode off
   ```

   After the change, Ultracode no longer forced xhigh effort and stayed on at any effort level. In the VS Code extension, use the Ultracode on/off switch under the Effort slider, which replaced the slider's Ultracode stop.

5. **Retry broken MCP servers together.** If several MCP (Model Context Protocol) servers did not come up, run this in the interactive terminal:

   ```
   /mcp reconnect all
   ```

   The command, also new in 2.1.284, retries at once every server that failed to connect or needs authentication.